Anthropic's article "How to scale agentic coding across your engineering organization" suggests five practical activities for a pilot group of developers:

- Creating custom slash commands for common tasks like database migrations or feature scaffolding
- Building CLAUDE.md files that capture coding standards and project-specific context
- Identifying repetitive workflows worth automating (boilerplate generation, test creation, dependency updates)
- Setting up a dedicated channel for troubleshooting and knowledge sharing
- Developing wrapper scripts for third-party tool authentication

The article says the pilot phase should surface both opportunities and challenges before access expands.